`pack.mjs`, the packer of the html-plan plugin in the GitHub repository anthropics/claude-plugins-community, copies code from files into the plan page, and it limits how it does so. It reads nothing outside its `--root` folders and the page's own folder. It refuses files that look like they hold a secret. When it finishes, it lists every file whose code is now inside the page. The skill's blocks reference advises: "Check that list before you publish or share."